Developers at a logistics company complain that Claude Code pauses before writing files and sometimes refuses. Their engineering manager suspects the team's own hooks but cannot say whether they are slow, broken, or blocking on purpose.

Claude Code's OpenTelemetry event `claude_code.hook_execution_complete` reports the results of the hooks counted in the matching `claude_code.hook_execution_start` event. It breaks the outcomes into four counts: `num_success` for hooks that completed successfully, `num_blocking` for those that returned a blocking decision, `num_non_blocking_error` for those that failed without blocking, and `num_cancelled` for those cancelled before completion. `total_duration_ms` gives the wall-clock duration of all matching hooks. Filtering on a `hook_name` such as `"PreToolUse:Write"`, the manager can read delay from `total_duration_ms`, refusals from `num_blocking`, and failures that let work continue from `num_non_blocking_error`.